The reels-concept-angles skill belongs to Instagram Reels Skills - Automations.app, a plugin of 12 instruction-only skills in the Claude marketplace. It accepts a product, an audience insight or an editorial brief as a starting point and turns that into distinct Instagram Reels concepts. Each concept comes with a visible payoff, proof and production constraints.